The `client.beta` namespace of the Anthropic TypeScript SDK holds the methods for Claude Managed Agents. Among them are `client.beta.environments.create`, `client.beta.agents.create` and `client.beta.sessions.create`, which create an environment, an agent and a session respectively. The `client` object is an instance of `Anthropic`, the default import of the `@anthropic-ai/sdk` npm package.

```bash
npm install @anthropic-ai/sdk
```

```typescript
import Anthropic from "@anthropic-ai/sdk";

const client = new Anthropic();
```